`available_models`, when returned by a bootstrap endpoint (the HTTPS handler that supplies per-user config to the Claude for Office add-in), overrides the model picker for that user. Its semantics and entry forms match the manifest key of the same name. The value is a JSON array whose entries are plain ids, `{id, label}` objects, or a mix of both:

```json
"available_models": [{ "id": "claude-opus-4-8", "label": "Opus 4.8" }, "claude-sonnet-5"]
```

Since the key is an override, the array has to list every model that the user should keep.